# Reference card: streamed thinking on the Claude API

**What stays fixed.** A streamed `thinking` block, which carries Claude's reasoning or a progress update, follows one sequence. `content_block_start` opens it as `{"type":"thinking","thinking":"","signature":""}`. Then come `content_block_delta` events of type `thinking_delta`, a single `content_block_delta` of type `signature_delta`, and finally `content_block_stop`. The signature event looks like this:

```sse
event: content_block_delta
data: {"type":"content_block_delta","index":0,"delta":{"type":"signature_delta","signature":"EqQBCgIYAhIM1gbcDa9GJwZA2b..."}}
```

**What the `display` value changes**

| To receive | Use | Note |
| --- | --- | --- |
| A title per text-bearing event | `"titles"` | One thinking title in each |
| Progress text only | `"updates"` | Reasoning blocks stream an empty string |
| No thinking text | `"omitted"` | At least one `thinking_delta` arrives, empty |
| Summary text | `"summarized"` | On some models it follows the reasoning |

**What the model changes.** Summary timing is model-specific: it either streams as Claude thinks or appears after the reasoning finishes, the latter being the case on Claude Opus 5.6 and Claude Sonnet 5.6. Summary shape varies too. Claude Opus 4.6, Claude Sonnet 4.6, Claude Opus 4.5 and Claude Haiku 4.5 give summaries whose first few lines are richer in detail than the later ones.

**What the block type changes.** A `redacted_thinking` block, which the API can return when reasoning is redacted for safety, is delivered in one piece inside `content_block_start`. An estimated token count may come after it.

**What to store.** Let the SDK's helper build the final message, so that no block loses its signature.